**Q: I answered a slow tool call with the text "Still working, I'll send results later." Why can't I send a second result for that call on the Claude Messages API?**

The wording of `content` doesn't make a call async. A call's first `tool_result` with no `status` is a final result, whatever its text says, so that call accepts no late results, meaning further results sent for it afterward. The `status` field has three values, `running`, `completed` and `failed`, and `running` is the only one that keeps the call open. Answer like this instead:

```json
{ "type": "tool_result", "tool_use_id": "toolu_01", "status": "running", "content": "Job 42 is still running." }
```

A request whose `messages` contain a running or late result must also declare the wait tool (`wait_20261101`) in `tools`.